An electrician is about to link his brokerage account to an AI assistant, and his sister asks a blunt question: if the assistant gets something wrong, is anyone at the broker checking, and who carries the loss?

The Scalable Capital plugin listing in the Claude marketplace answers with a set of warnings. It states, "AI makes mistakes." It says Scalable Capital does not review or monitor Claude and does not provide investment advice. On which terms apply, it says, "Claude’s responses and actions are subject exclusively to the terms of Anthropic." On risk, it says, "You bear the risks of investing." By the listing's account, then, Scalable Capital is not checking what Claude tells the electrician, and the investing risk stays with him, even though Claude can view account information and place orders once he authorises the connection.